Parsing sentences like "change Tuesday to Thursday on the third line" out of chat replies had become a pile of regular expressions in a yoga studio's class-schedule app. Every new phrasing broke something.

The `str_replace` command of Claude's text editor tool replaces that parsing with structured data. When a supported model such as `claude-opus-5-6` uses it, Claude constructs a properly formatted tool use request holding both the old text and the new text:

```json
{
  "type": "tool_use",
  "id": "toolu_01A09q90qw90lq917835lq9",
  "name": "str_replace_based_edit_tool",
  "input": {
    "command": "str_replace",
    "path": "schedule.txt",
    "old_str": "Gentle Flow: Tuesday",
    "new_str": "Gentle Flow: Thursday"
  }
}
```

The application extracts the file path, old text and new text from `path`, `old_str` and `new_str`, performs the replacement in the file, and returns the results to Claude. The `old_str` value must match the file exactly, including whitespace and indentation.